**Q: Checking my understanding: the client comms log in the legal-clinic plugin is just a record of contact, and my thinking about case strategy goes somewhere else?**

That's correct. The `client-comms/` README in Anthropic's Claude for Law School Clinics plugin (`legal-clinic`, in the anthropics/claude-for-legal repository) describes the log as a factual record of contact, not legal work product. Its instruction reads: "Keep substance in the log; keep strategy and analysis elsewhere." In practice, what was said during a call, email, text, letter or meeting goes into the case's `log.md`. A student's assessment of the case or plan for what to argue does not, and substantive analysis belongs in the intake, memo and status files.